# Worked example: one Claude Code Ctrl shortcut on three keyboard setups

Claude Code's keybindings file, `~/.claude/keybindings.json`, maps keystrokes to actions. Suppose that it binds Ctrl+W to open an external editor from the chat input:

```json
{
  "bindings": [
    {
      "context": "Chat",
      "bindings": {
        "ctrl+w": "chat:externalEditor"
      }
    }
  ]
}
```

The key name is the Latin `w`. It stays Latin for every user below, because Ctrl shortcuts are written with Latin characters even when the active layout types something else.

**Setup 1: a Russian layout, in a terminal that uses the Kitty keyboard protocol and reports the key's US-layout position.** The user holds Ctrl and presses the physical W key. For non-Latin layouts such as Cyrillic, Claude Code matches on the reported position, so `ctrl+w` fires.

**Setup 2: a Russian layout, in a terminal that doesn't report the position.** Claude Code now goes by whatever the terminal sends for the keypress, which gives two possible outcomes. When the terminal sends an ASCII control code, the Latin shortcut triggers. When the keypress arrives as the Cyrillic character, no binding matches.

**Setup 3: an AZERTY layout.** AZERTY types Latin letters but arranges them differently. Under this kind of layout Claude Code matches the letter that the key types, so the user presses Ctrl with the key that types W. By the same rule, Ctrl plus the key labeled A triggers `ctrl+a`.